An engineer at a print-on-demand shop is adding comments to the three wrapper modules of a mockup agent that answers sellers while images render. One module handles agents, one sessions, and one environments, and she wants each comment to state the right data terms.

The agent runs on async tools in Claude Managed Agents, a beta feature that lets the conversation continue while tool calls run. Its data handling terms name three applicable endpoints, which match her modules:

- `/v1/agents`
- `/v1/sessions`
- `/v1/environments`

One comment serves all three. For HIPAA, the status is "Not eligible". For zero data retention (ZDR), the status is also "Not eligible", and the only exception is self-hosted Managed Agents under Legacy ZDR. She can add that sessions are stateful resources whose transcripts persist until they are deleted.